Priyanka runs reliability for a billing assistant and suspects that two of its specialist agents nearly always fire one after the other. She has production logs and wants numbers.

The skill in Anthropic's single-agent-loop-kit ships a script for this, next to its `SKILL.md`. It needs a trace export with one line per subagent call, carrying a trace id, a timestamp and the agent name:

```bash
python3 <skill folder>/scripts/coupling_map.py traces.jsonl
```

The script reports volume, time share, the most common sequences and which pairs run back to back. Priyanka adds `--exclude <name>` only if the router itself appears as an agent in the file.

Had she no traces, the audit would work out the chains from the code, where one agent's output is another's required input, and mark the traffic columns as inferred.